`prev_page`, in the response to `GET /v1/sessions` on Claude Managed Agents (beta), is the cursor that moves a session listing back by one page. The client reads it and sends it as the `page` parameter of a new request:

```
GET /v1/sessions?page=<prev_page value from the current response>
anthropic-beta: managed-agents-2026-04-01
```

On the first page the field is `null`. The step has to be written by hand, since auto-pagination in the Anthropic SDKs is forward-only. Sessions are currently the only Managed Agents endpoint with backward pagination.